**What Claude Code sends to `api.anthropic.com` before fetching a page**

When Claude Code is about to retrieve a web page with its WebFetch tool, it first contacts `api.anthropic.com` with a single piece of information, the hostname of the requested URL. Neither the complete URL, its path nor the page contents go along. The purpose is to compare the host with Anthropic's safety blocklist. This lookup is called the WebFetch domain safety check, and it happens by default whichever model provider is in use.